A webhook subscription to MCP events normally ends by itself: the client quits refreshing it and the TTL expires. Two situations call for an explicit request. One is wanting deliveries stopped and server resources released immediately. The other is a no-expiry subscription, which does not lapse and has no other client-initiated cleanup, although a server granting one MUST NOT assume that the request will arrive. SEP-3415 (created 2026-10-05, status Final), which defines the Model Context Protocol's Events extension, calls this request `events/unsubscribe`.